**My company already has a commitment with Anthropic. I figured that can't go toward a partner's tool like Higgsfield AI, so we'd need separate budget. Is that so?**

No, the commitment can be used. Higgsfield AI, an AI creative production platform labeled "Powered by Claude," is available through the Claude Marketplace, and an organization with an existing Anthropic commitment can apply that commitment to buying it there. The listing puts it this way: "If you have an existing Anthropic commitment, you can apply it here." It also invites organizations to contact the team to find the right purchasing path for them.